# Briefing: Server-Side, Salesforce and POS Work in StoreConnect Agent Skills

**Subject.** This briefing covers the parts of the StoreConnect Agent Skills plugin, listed in the Claude marketplace, that deal with what lies behind a StoreConnect storefront page: the connection, request logic, Salesforce-side code, records and point of sale (POS).

**Connection.** The plugin includes a StoreConnect connector, and the address it connects to is mcp.storeconnect.com.

**Logic around a request.** Server-side logic that runs around a StoreConnect page request is written in Liquid controller templates. The `storeconnect-controllers` skill covers these templates. Among its topics are the three phases (before, after and final), the registered controller/action key rule, and action tags such as params and variables.

**Logic in Salesforce.** A different skill, `storeconnect-apex-integration`, handles customer-owned Apex and other Salesforce-side patterns around a storefront. It includes deciding whether a requirement needs Apex in the first place, and it covers the use of supported records and automation.

**Records.** Data operations on store content, catalog, theme and configuration are assigned to the `sc-salesforce-manager` agent. It has two routes for managing StoreConnect records and relationships: connected StoreConnect tools or Salesforce data tooling.

**Point of sale.** StoreConnect POS has its own agent, `sc-pos-developer`, which both configures and extends it. The areas it handles include outlets and registers, payments and fulfillment, layouts, views and actions, and printing, sync and hardware.